`MCP_DISCOVERY_CACHE_TTL_S` is a Claude Code environment variable that sets how many seconds an entry in the MCP discovery cache is used without a refresh. The default is 900. It matters only while the discovery cache is on, which `MCP_DISCOVERY_CACHE=1` turns on. If Claude Code starts with an entry older than the TTL, it keeps using the entry and refreshes it in the background. An entry older than `MCP_DISCOVERY_CACHE_MAX_STALE_S` is discarded instead, and that same limit, 4 hours by default, caps the TTL.

```bash
export MCP_DISCOVERY_CACHE_TTL_S="1800"
claude
```